The tres-report-advisor skill in the TRES Finance plugin for Claude Code gives two answers for staking rewards. Rollup Breakdown (`ROLLUP_BREAKDOWN`) is for the individual reward transactions behind a rollup, that is, behind an aggregated entry. Asset Balances (`RAW_BALANCES`) is for the current staking position balances, and it should be filtered to Balance State = "Locked" or "Claimable".